# Reading the Server Card of a connected MCP server

A Server Card (SEP-2127) is a static JSON document that describes a remote MCP server well enough to connect to it before any protocol exchange. Since version 2.21.0, the MCP Inspector web client displays that card next to the live connection. For a Streamable HTTP or SSE connection, open **Connection Info**, where every section collapses, and find **Server Card**. Two buttons, **Run hosting checks** and **Refresh**, sit at its top.

## Where the card comes from

The Inspector first tries the location it remembered when the server was imported. Failing that, it uses the reserved address `<server URL>/server-card`. The **Source** line names which of the two supplied the card and adds four details: its origin (same origin, or each origin a redirect passed through), whether HTTPS was used, the time of the fetch, and the `ETag`.

## What is displayed

A table of differences between the card and the live connection comes first, and in every disagreement the live value is authoritative. Beneath the table are the card's source, name, title, version, description, remotes and extensions info. **Card JSON** opens the raw document.

## When there is no card

Publishing a card is optional. A `400`, `404`, `405`, `406` or `410` response is therefore displayed neutrally and is never a warning. Every other status, and any card that fails validation, appears as an error.

## How fresh the view is

The Inspector holds a card in memory for as long as its `max-age` allows and revalidates it with `If-None-Match`. It does not poll, so after republishing a card, press **Refresh** to revalidate it.